**Q: First time trying prompt caching with Claude Sonnet 4.6, and the price list shows three cache rates. What is each one for, and why are two above the normal input price?**

Two rates cover putting content into the cache, and one covers reading it back. On Claude Sonnet 4.6, per million tokens (MTok):

| Operation | Price |
| :-- | :-- |
| Base input | $3 |
| 5-minute cache write | $3.75 |
| 1-hour cache write | $6 |
| Cache read | $0.30 |

Writes carry a premium of $0.75 or $3 per MTok over ordinary input, depending on the duration. The saving arrives on reads, which cost $2.70 per MTok less than base input. These figures are specific to Sonnet 4.6. Cache read pricing differs by model, so look up the rate again if you change models.